**Q: I assumed `meeting_assistant_started` tells me the Claude Meetings assistant got into the call. Where do I see whether it really joined, and how outside guests were handled?**

Joining is reported by `meeting_assistant_updated`. In the Claude Compliance API's `GET /v1/compliance/activities` feed, that type is recorded when the Claude Meetings assistant (the note-taker that attends as a separate participant) joined a meeting, did not join it or left it. The same type covers the assistant being asked to pause or resume, and being told whether to treat an external guest as a colleague in the meeting.

A member's list of trusted guests for meetings has its own pair of types. `meeting_trusted_guest_added` records a member adding an external guest to their list, and `meeting_trusted_guest_removed` records a member removing one.